**Confirmation before the first message in an imported chat**

The origin of an imported session determines what Claude Desktop in third-party (3P) mode asks when the user first writes in it. Sessions begun on this computer under the app's previous third-party configuration may go ahead silently, or need a click on **Continue** in a **Continue this conversation?** prompt. Everything else, including a chat from claude.ai, requires clicking **Trust and resume** on the prompt titled **Resume imported session?**.